The admin of a company building a warehouse-inventory assistant tries to sign in for organization management with `ant`, the Claude API's command-line tool. `ant auth login --profile admin --admin` stops with this message:

`This organization doesn't allow signing in without an API key`

The fix is to run the same sequence again, swapping `--admin` for `--scope "org:admin"`:

```bash
ant profile list
unset ANTHROPIC_API_KEY

ant auth login --profile admin --scope "org:admin"
export ANTHROPIC_AUTH_TOKEN=$(ant auth print-credentials \
  --profile admin --access-token)
```

She runs it in a shell kept for administration, with the latest `ant` version and the admin role. The token that results has a limit: it is able to manage the organization, for example with `ant organization:users list`, but it can't be used to call Claude. Testing the assistant's prompts will need a different credential.